**Q: My serializer emits camelCase by default, so I'd get `bestVariant` and `perfFields` in the hillclimb state file. Fine? And can I write it as YAML?**

Neither matches the format. The hillclimb `state.json` file is JSON, and its field names are `snake_case`, so those two keys are `best_variant` and `perf_fields`. Configure the serializer accordingly.

Two other conventions apply. Arrays preserve their order, which matters for `variants`, where the baseline comes first. The version is declared in a top-level identifier:

```json
{ "schema": "hillclimb/v2" }
```

That snippet shows only the identifier. A real file also carries the required `metrics`, `variants` and `examples` arrays.